Turning brand documents, conversation transcripts, a discovery report or direct input into brand voice guidelines that an LLM can use is one job of Tribe AI's Brand Voice plugin for Claude Cowork. These inputs can be mixed in any combination, and the discovery report is the output of the plugin's `/brand-voice:discover-brand` command. As the argument, the user supplies documents, transcripts, or simply a description of what they have. The command that takes those sources and produces the comprehensive guidelines is `/brand-voice:generate-guidelines`.